**What does Anthropic say changed for coding agents in 2025? I keep hearing it was a big year.**

In the foreword to its 2026 Agentic Coding Trends Report, titled "From assistance to collaboration," Anthropic describes 2025 as the year coding agents went from being experimental tools to being production systems. A coding agent here means an AI system that carries out programming work rather than only suggesting text. The report's measure of the shift is concrete: these systems shipped real features to real customers. Anthropic uses this account of 2025 as the starting point for its predictions about 2026, which it presents as forecasts rather than settled outcomes.